**I run a small agency, and Docfarm looks like a tool aimed purely at startup founders pitching investors. Is that the only audience?**

No. Docfarm's Claude marketplace listing names four audiences, and agencies are among them. Founders share pitch decks and investor updates while tracking which page gets the most or least attention. Sales teams share presentations and RFP (request for proposal) responses with global enterprise clients. Consultants co-edit findings with global teams from any AI agent and rebuild old decks into mobile-responsive pages. Agencies and creators distribute media kits, templates, pitches and help docs using a single permanent link, which is the case the listing describes for a business like an agency.